The `AgentUpdateParams` builder in Anthropic's Java SDK has a `.system(...)` method that supplies replacement text for the system prompt of a Claude Managed Agents agent that already exists. The built params are the second argument of the beta `update` method, after the agent ID:

```java
import com.anthropic.models.beta.agents.AgentUpdateParams;

var params = AgentUpdateParams.builder()
    .version(agent.version())
    .system("You are a helpful coding agent. Always write tests.")
    .build();
var updatedAgent = client.beta().agents().update(agent.id(), params);
```

Here `agent` is the object returned earlier for that agent. Since the prompt changes, the update creates a new agent version.